Without the audit scope `read:org_audit`, learning who made a Security posture attestation in Claude Enterprise takes two Compliance API scopes on the same Enterprise Admin API key, and either one alone falls short. Even with both, the detail appears only if the endpoint returns it for that organization. The required pair is `read:compliance_user_data` plus `read:compliance_org_data`.